`configs` is the list on the Claude Managed Agents `agent_toolset_20260401` toolset where the web tools get switched off. Both should be named explicitly:

```yaml
type: agent_toolset_20260401
configs: [{name: web_fetch, enabled: false}, {name: web_search, enabled: false}]
```

Leaving the list out is not equivalent, since a bare toolset enables both tools. The environment (the sandbox config) is only a partial safeguard: among its `networking` choices, `limited` alone restricts the web tools, and it restricts them to the hosts in `allowed_hosts`.